**"Take input, produce output, stop"**

Plenty of agent work follows this pattern: translating a batch, generating a nightly report, processing invoices or running a one-off analysis. A Claude Agent SDK agent doing such jobs needs no HTTP server and has no sessions or state to keep. It can read its prompt from an environment variable, run a single time, print its answer and shut down. That minimal setup, one prompt per container, is the ephemeral deployment.